The `fallbacks` field, which enables the Claude API's server-side fallback beta, works on requests that stream and on requests that don't. In both modes a safety classifier refusal can be retried on another model. Streaming brings two cautions. Each attempt's `max_tokens` caps only that attempt's output, so the total in a stream can be higher. The tool runner works with `fallbacks` without streaming, but a tool runner stream can fail after a fallback.